**Q: I saw `&anthropic.BetaManagedAgentsSessionAsyncToolsEnabledParams{}` with nothing inside the braces. Did the author forget to fill it in?**

The empty struct is correct. In the Go SDK for Claude Managed Agents (beta), `AsyncTools` is a field you set at session creation, and its type is the union `anthropic.BetaManagedAgentsSessionAsyncToolsParamsUnion`. Choosing the `OfEnabled` variant is what enables async tools for that session, so the struct it points to can stay empty.

```go
AsyncTools: anthropic.BetaManagedAgentsSessionAsyncToolsParamsUnion{
    OfEnabled: &anthropic.BetaManagedAgentsSessionAsyncToolsEnabledParams{},
},
```

Place this inside the `anthropic.BetaSessionNewParams` that you hand to `client.Beta.Sessions.New`, alongside fields such as `Agent`, `EnvironmentID` and `VaultIDs`. Because the setting travels with the session request, include it in each session creation call where you want async tools enabled.